A procurement lead is about to renew a software supplier's contract and is unsure whether everything was signed the first time. She also wants to know whether any other agreement with that supplier runs out soon. Anthropic's Legal Productivity Plugin, in the anthropics/knowledge-work-plugins repository, includes a skill called vendor-check whose description names these situations. It is intended for onboarding or renewing a vendor, for getting a consolidated view of what is signed and what is missing (the description lists MSA, DPA and SOW as agreement types), and for checking approaching expirations and surviving obligations. Her renewal touches all three uses. She runs `/vendor-check` followed by the supplier's name, and the skill reports the agreements found, the gaps and the deadlines.